**Q: I want to move our Binder Gauntlet runs onto the shared cluster. I'm not an admin there, but my understanding is that I don't have to be. Correct?**

Correct. Cluster-admin rights are not needed for Route B, the Binder Gauntlet guide's name for scaling out by submitting each GPU step as a batch job. You need one of two things: a Kubernetes namespace with a GPU node pool in which you can create Jobs, Pods and a PersistentVolumeClaim, or a Slurm partition with GPUs. The file `cluster/README.md` in the `binder-gauntlet` folder of Anthropic's `anthropics/life-sciences` repository gives the exact requirements.

The guide cautions that this route is documented but has not yet been run on a customer's own cluster, and it advises moving there only after Route A, a single GPU machine, has proven your `TOOLS.md`.